**Why a plugin's local server stopped running**

An engineer at a retailer complains that a plugin from the company marketplace lost its tools after Claude Desktop updated. Gareth, the administrator of the third-party (3P) deployment, had set `isLocalDevMcpEnabled` to `false` long ago.

Version v3.1623.0 (2026-10-20) widened what `false` covers. It also stopped local MCP servers from plugins, including the organization's marketplaces; servers from Claude Code's `managed-mcp.json` that use `${VAR}`; and, in Code, servers from Claude Code's own configuration files. Remote servers and org-plugins directory servers still run, which explains why other connectors kept working.

Version v3.1623.4 (2026-10-22) refined the `managed-mcp.json` case. A local server that uses `${VAR}` only in its `env` values runs again, while one with a variable in its command or arguments is still stopped.